**Code review: counting completions from the Claude Academy Org reports CSV**

Org reports is Claude Academy's record of an organization's course activity. This Python function receives its CSV rows as dictionaries keyed by column name and collects the learners who finished a course.

```python
def finishers(rows, slug):
    return {r["learner_email"] for r in rows
            if r["course_slug"] == slug and r["badge_issued_at"]}
```

**Key on the account ID.** Some rows have an empty `learner_email`, so those learners would collapse into one blank entry. The `claude_account_id` column still identifies them.

**Don't treat the badge date as the test for finishing.** When a learner's badge is deleted, the row shows Completed with an empty `badge_issued_at` until they claim a new badge. The function would drop that person. Test `state`, whose values are Enrolled, In progress, Completed, Badge earned and Withdrawn.

```python
def finishers(rows, slug):
    return {r["claude_account_id"] for r in rows
            if r["course_slug"] == slug
            and r["state"] in ("Completed", "Badge earned")}
```

**Document how the input is exported.** The download holds every row matching the Learners table's search, course and status filters, so a leftover filter shrinks the count. Whoever exports it should click "Clear all" first. Choosing 30 days, 90 days or All time doesn't alter the download, so a date range has to be applied in code to `enrolled_at`, `completed_at` or `badge_issued_at`, all of which are in UTC.

**Drop the planned average-score feature.** The report covers courses, status, email or account ID, and dates. Quiz scores, attempts, time spent and the questions members asked Claude are not in it.